When building alerts on changes to security control attestations, a developer has two timestamps to consider. One is `created_at`, which for an `attested` action is when the person attested. The other is when the integration itself stored the activity. Since Security posture activities can show up late in the Compliance API Activity Feed, bearing an older `created_at`, the alerts can be keyed to the time of storage instead of to that field.